**Q: I just finished "A closer look at Delegation" on Claude Academy and only practiced on a tiny task. Does the course ever apply this to something bigger?**

It does, starting with the very next lesson of AI Fluency Framework Foundations. There you select a multi-step project that interests you, define your vision for it, and break it down into tasks. You then create a delegation plan that strategically divides the work between you and AI, much as you did in the small-task exercise. The project doesn't end with that lesson. You keep working on it through the rest of the course, using it to apply all of the AI Fluency competencies as you go.